A privacy lawyer set up her review tools months ago around the places where her company operates. Today's agreement comes from a counterparty based somewhere else, and she asks how far she can trust the automated review. The dpa-review skill in the privacy-legal plugin (Anthropic's anthropics/claude-for-legal repository) states its limit directly: it assumes the jurisdictional scope specified in her configuration. Its reason is that privacy rules, response deadlines and lawful bases vary materially by jurisdiction, with GDPR, state consumer privacy laws and sectoral law each differing. The skill warns that if the controller, the processor or the data subjects (the people the data is about) are in a different jurisdiction than the one configured, the review of the Data Processing Agreement may not apply as written.